A postdoc in a cell biology lab spends much of her week on the digital chores that surround each experiment, and she wonders whether any AI application was designed for that side of life science work specifically. Anthropic offers one: Claude Science, which Anthropic's Claude Science product guide lists as in beta. The guide describes it as an application for every digital step of life science. Anthropic frames it as its answer to what it calls the "toil tax" on every experiment, a phrase for the labor that each experiment carries with it. The application's scope matches her question, since it is aimed at the digital steps across life science as a whole and not at one narrow task. Because Claude Science is in beta, she should weigh that status when she raises it with her principal investigator.